Someone who wants to create or redesign a dashboard, a website, or screens for a web or mobile app from inside a Claude conversation can do so on a design canvas that appears in chat. The plugin offering this is Subframe, found in the Claude marketplace, whose own listing positions it as a free alternative to Figma for UI design and editing.